**The `tools` option in the Claude Agent SDK for TypeScript**

`tools`, added in version 0.1.57 of the Claude Agent SDK for TypeScript, specified the exact set of built-in tools available to the agent. Three forms were given:

```ts
tools: ['Bash', 'Read', 'Edit']                   // strict allowlist
tools: []                                         // all built-in tools disabled
tools: { type: 'preset', preset: 'claude_code' }  // all default tools
```

Leaving the option out preserved the existing behavior: all built-in tools stayed available, and they could be filtered with `disallowedTools`.